An email tool needs a recipient on every call, so its schema should list a required string called `to`. A Go developer using the Claude API SDK's beta tool runner does not write that schema by hand: struct tags express it, and `toolrunner.NewBetaToolFromJSONSchema` generates the schema from them. The name comes from the `json` tag and the requirement from the `jsonschema` tag.

```go
type SendEmailInput struct {
    To string `json:"to" jsonschema:"required"`
}
```

This type, `SendEmailInput`, is the input for the `send_email` handler.